A drone-mapping startup is closing a project channel in Slack, but the engineers want to reread their debugging conversations with Claude later. The developer handling the Terraform change wonders when to save them and how to tell which ones belong to this channel.

The time to save them is before the resource is destroyed. Removing a channel from Claude Tag deletes its settings, sessions, memory, and other Claude Tag data, with no way to undo it. With Anthropic's Terraform provider, the final stage runs in this order:

1. Check the channel in claude.ai.
2. Export any transcripts that must be kept.
3. Delete the `anthropic_beta_claude_tag_slack_channel` block and run `terraform apply`.

Transcripts name the channel by its agent ID, so that is the identifier to match. This stage follows an earlier apply that sets `deletion_protection = false`. The Claude Tag API is in beta and available only to Claude Enterprise organizations.